Two developers building a recipe-planning app have a fresh AWS account and working credentials, and they want the app to suggest weekly menus with Claude through Amazon Bedrock. One of them wonders whether anything has to be switched on before the first call.

One step comes first: requesting access to Anthropic's models. That request is made in the AWS Console, under Bedrock > Model Access:

```text
https://console.aws.amazon.com/bedrock/home?region=us-west-2#/modelaccess
```

The pair should also look at geography before they commit. Which Anthropic models Bedrock offers varies from one AWS region to another, so the model they have in mind may not be available in the region where the rest of their app runs. AWS keeps the latest list in its documentation on model availability by region, at `https://docs.aws.amazon.com/bedrock/latest/userguide/models-regions.html`. Checking that list and requesting model access both belong ahead of writing the request code.